To have Claude look in on slow subagents or background shell commands sooner or later than the default 30 minutes during a Claude Code `/goal`, change the first check-in interval. The later waits follow from it: a first interval of 10 minutes yields 20 minutes before the second check-in and 40 minutes thereafter. The setting for this is `CLAUDE_CODE_GOAL_CHECKIN_MINUTES`. Setting it to `0` has two effects, switching off both the check-ins (v2.1.234 or later) and the goal's automatic retries after failed turns (interactive sessions, v2.1.269 or later).